**12, 6 and 4 solvers**

Twelve attempts at once for Haiku, six for Sonnet, four for Opus: the count of simultaneous solvers falls as the model tier rises. The largest number goes to Haiku because a single solve there is considered weaker, and launching more of them means casting a wider net. These are the default parallel-solver counts in math-olympiad, Anthropic's Claude Code plugin that solves competition math problems and checks the proofs with adversarial verification, as recorded in its `model_tier_defaults.md` file.